**Briefing: three marketing workflows that Austin Lau runs in Claude Cowork**

**Who and when.** Austin Lau manages growth marketing at Anthropic. In an article dated June 3, 2026, he put the share of his work done in Claude Cowork, the delegation workspace in the Claude desktop app, at 90%. Before Claude Cowork existed he used Claude Code for long, multi-step, non-technical tasks. By his account it took him under a week to go from not knowing what a terminal was to Claude Code workflows that did 30-minute tasks in 30 seconds.

**Daily briefing.** This task runs at 6am every morning with connections to Slack and Gmail. Lau's prompt has Claude Cowork review unread emails and the channels he cares about, sort them into buckets and write a short report. The report contains a TLDR (brief summary) of what to look into, flagged emails grouped by type, channel summaries, and any overnight product-related incidents that could have impacted marketing.

**Budget pacing.** Connected to Google Ads and Meta Ads, Claude Cowork produces a live artifact in the desktop app, basically an HTML dashboard, that automatically brings in daily spend and calculates pacing. Lau gives campaign filters in plain English and can refresh the dashboard whenever he likes through his connectors. The alternatives he cites are manual exports into Google Sheets or a paid third-party extract, transform and load tool.

**Reporting.** Claude Cowork is connected to Google Search Console and pulls queries, countries and pages. It reconciles them into one sheet, whereas Google's default for a manual export is a separate CSV for each dimension.

**Caveat.** Lau advises readers not to copy these workflows but to notice the pattern that makes each one suitable for delegation.